`TUNNEL_ID` and the flag `--tunnel-id` supply the same input to `setup init`, the provisioning command for MCP tunnels on Claude Platform (research preview): the ID, of the form `tnl_...`, of an existing tunnel to attach to. The flag has no default. With no ID given, a new tunnel is created, except on a re-run where the output already stores an ID, which is then reused.

```bash
docker compose run --rm setup init \
  --api-url <claude-api-base-url> \
  --tunnel-id tnl_... \
  --output dir:/path
```